The Claude iOS app has vision capabilities, which Anthropic listed among its features at the May 1, 2024 launch. Users can supply material in three ways: using photos from their library, taking new photos, or uploading files. Anthropic said this gives them real-time image analysis, contextual understanding, and mobile-centric use cases on the go.